**`tool_addition` and `tool_removal` for tools declared at the start**

`tool_addition` and `tool_removal` are blocks of a system message that offer or withdraw a tool partway through a Claude API conversation. When every tool is known at the start, declare them all on the first request, setting `defer_loading: true` on those to be offered later. Then name the tool in the block. Either beta header works: `inline-tools-2026-09-15` or `mid-conversation-tool-changes-2026-07-01`.

```json
{
  "role": "system",
  "content": [
    {
      "type": "tool_addition",
      "tool": { "type": "tool_reference", "name": "search_tickets" }
    }
  ]
}
```